Criteria, routing and lessons are kept in git because git content gets reviewed, whereas the facts Claude carries between conversations in a Slack channel, known as channel memory, are checked by no one. Where the two disagree, the files take precedence. Tool names get similar discipline: they are bound in `STACK.md`, and finding one inside a skill in a fork counts as a bug. These two exclusions, unreviewed memory and vendor coupling, are among the things Anthropic's On-Call Kit deliberately avoids.